A parser in a solar installer's reporting tool expects `2025-09-08` and fails when Claude Code usage rows arrive with a longer value. The mismatch comes from two formats in the Claude Code Analytics API, the Admin API endpoint for daily Claude Code metrics. The request's `starting_at` parameter is a plain YYYY-MM-DD date, but the `date` field in each returned record is a UTC timestamp in RFC 3339 format, the internet date-and-time notation with a `T` separator. Each record also carries `organization_id`, the UUID of the organization:

```json
{
  "date": "2025-09-08T00:00:00Z",
  "organization_id": "dc9f6c26-b22c-4831-8d01-0446bada88f1"
}
```

The fix is to parse `date` as a timestamp in UTC instead of matching it against the request string, and to treat `organization_id` as a UUID value.